Where does the browser live when an agent built on the Anthropic API reads and acts on web pages through the browser use tool? It remains in the developer's environment, hosted by the developer's application, because the browser actions are not run by Anthropic. This arrangement applies to the client toolset identified as `browser_toolset_20260801`.